Several full sessions running at once, a coordinating conversation in which Claude spends its own tokens reading thread reports and choosing next steps, and threads that keep watch on pull requests all count against a plan's usage. Together they explain why usage limits arrive sooner than with one session, most of all on a Pro plan, when work runs in Projects, the public beta Claude Code feature.